An associate at a regional law firm has been asked to pitch an AI tool internally. He knows the meeting will include the IT manager and the firm's top lawyer, and he expects them to ask how safe the tool is and what introducing it would involve.

To prepare, he can watch "Claude for Legal teams," Anthropic's on-demand webinar about Claude Cowork. Among the things it lists for viewers to learn are practical answers on security, on data privacy, and on "the rollout questions your IT team and GC are going to raise." GC stands for general counsel. Those two groups match the people he has to face, so the webinar addresses his audience directly. Anthropic's description also says the session takes questions on what it looks like to actually roll Cowork out. The webinar is at https://claude.com/resources/webinars/claude-for-legal-teams.